Power BI Skills - Automations.app is a plugin listed in the Claude marketplace on claude.com. Its listing describes it as a set of Agent Skills for Power BI and names nine areas of coverage: semantic models, DAX, Power Query, refresh, security, report design, performance, governance, and marketing analytics. The listing page offers an "Add to Claude" link for the plugin.